The lift-ticket office at a ski resort uses very large monitors. A developer automating its desktop sales program with Claude Sonnet 5.6 plans to send raw captures, and to treat positions that follow a magnified view as relative to the magnified image.

Both plans conflict with how the computer toolset (`computer_toolset_20260801`) works on the Claude API. First, the screenshots his application returns must already fit the model's image limits, so an oversized capture has to be reduced by his own code before it goes into a `tool_result`.

Second, coordinates are in the pixel space of the full screenshots he returns, and that still holds after a `zoom` call. A `left_click` following a zoom needs no crop offset. If he shrank the full screenshot to half the monitor's width and height, a click at (300, 200) corresponds to (600, 400) on the monitor.